Claude Fable 5.2 and Claude Mythos 5.2 bill prompt cache reads at 0.025× the base input price, which is $0.20 per million tokens (MTok). Claude Fable 5.1 and Claude Mythos 5.1 share that multiplier at $0.25/MTok. The next tier is 0.05×: Claude Opus 5.6 and Claude Opus 5.5 at $0.20/MTok, Claude Sonnet 5.6 and Claude Sonnet 5.5 at $0.10/MTok. Other models read at about 0.1×. A cost estimate for Claude API prompt caching therefore has to use the rate of the model it actually calls.